**Several people in our Claude Enterprise org asked for the same connector. Can I say yes to all of them from a script instead of clicking through claude.ai?**

Yes. The Claude Admin API has an Approve Connector Request endpoint for this:

```http
POST /v1/organizations/connector_requests/{directory_connector_id}/approve
anthropic-beta: ce-connectors-2026-09-16
```

A Connector Request gathers the requests that members made for one connector listed in the connector directory. One call approves that request, which does two things: it enables the connector for the organization, and it approves every member who is waiting on it. You don't loop over individual requesters. The endpoint belongs to the Connectors API, which is in beta and open to Claude Enterprise organizations only, and it needs an Admin API key with the `write:connector_requests` scope.